**Q: Clicking through claude.ai settings doesn't scale for us. What does a program authenticate with to manage Claude Enterprise, and which API is the audit one?**

The credential is an Enterprise Admin API key. It manages a Claude Enterprise organization through the APIs that its scopes cover, so the scopes on the key decide which APIs your program can work through. Check that they cover each API that the program will call.

For audits, the API is the Compliance API, which reads records. In Claude Enterprise it reads activity records and also chats and files. It is one of the features that are turned on once for the parent organization and then apply to every linked organization.

A Console Admin API key is a different credential, and it manages a Claude Console organization.